**Running both reference agents from commerce-agents on one marketplace. Who does each one remember things about?**

Each has its own subject. In a marketplace deployment of the reference agents in Anthropic's anthropics/commerce-agents repository, the merchant agent's memory subject is the operator's own business, keyed by that business's `merchant_id`. A shopper's facts are keyed by the shopper instead. The commerce-merchant-operations skill, part of the commerce-builder Claude Code plugin, states this among its marketplace rules. On the merchant side the key comes from `memory_subject` in `merchant_agent/executor.py`, and the extraction prompt in `merchant_agent/memory.py` excludes anything about an identifiable customer.